A museum's audio-guide builder has Claude Opus 5.6 save narration scripts through a tool with eager input streaming, where input arrives as generated and unvalidated by the server. Occasionally the Anthropic Python SDK raises `ValueError` mid-stream on JSON it cannot parse. The developer tries to report the error to Claude but finds no call ID to cite.

None exists. The `tool_use` block never completed, so there is no `tool_use_id` for an error `tool_result`. Send the same turn again with `messages` unchanged, and cap the attempts:

```python
json_retries = 0
while True:
    try:
        with client.messages.stream(
            model="claude-opus-5-6",
            max_tokens=64000,
            tools=tools,
            messages=messages,
        ) as stream:
            for event in stream:
                if event.type == "text":
                    print(event.text, end="", flush=True)
            response = stream.get_final_message()
        json_retries = 0
    except ValueError:
        json_retries += 1
        if json_retries > 2:
            raise
        continue
    # stop_reason checks and tool execution follow
```

The reset to 0 after a successful stream makes the cap count consecutive failures of one turn.